**Do `@inline` plugins lose `allowed-tools` under managed-only permission rules?**

*We load plugins for a single session, the ones with ids ending in `@inline`. With `allowManagedPermissionRulesOnly` on, does Claude Code drop their `allowed-tools` frontmatter?*

Only if three conditions are all met:

1. The session is a Code session or Cowork session, not a cloud session, and the Claude Desktop app itself starts Claude Code for it.
2. Your managed settings set the key. An embedding host's parent settings setting it alone doesn't count.
3. The session runs Claude Code v2.1.305 or later.

Outside those Desktop sessions, `@inline` plugins keep their `allowed-tools`. The single exception is a plugin named `anthropic-skills`, which doesn't keep the field there.